**Q: Checking my understanding: for MCP tunnels in the Anthropic Terraform provider, the credential has to be a federation profile?**

That's right. MCP (Model Context Protocol) tunnels and their certificates need a federation profile, and it must have one of two scopes: `workspace:manage_tunnels` or `org:admin`. Either scope is enough.

The credential that the provider needs depends on the resource, so this requirement is separate from others you may have set up already. Claude Managed Agents resources, for example, take an API key or profile for the workspace, and workspaces take an `org:admin` profile or an Admin API key. For tunnels and their certificates, the listed credential is a federation profile.